The member list of a game studio's Claude organization is one name shorter on Monday, and no administrator remembers removing anyone. The studio head wonders whether the person walked out on their own and what role they held. The Claude Compliance API answers this with the `org_user_left` activity, returned by `GET /v1/compliance/activities`, which records that a user removed themselves from the organization. A separate type, `org_user_deleted`, records that a user was removed from the organization. On an `org_user_left` activity, the optional `previous_role` field gives the role the member held before leaving, for example "user" or "admin", and it may be null. Filtering with `activity_types[]=org_user_left` narrows the feed to these voluntary departures.